**Q: New to Zoom bots here. As I understand it, nobody has to sign in before my bot can send messages with the Chatbot API. Did I get that right?**

Yes. Per the API Selection Guide in the team-chat skill of the partner-built Zoom plugin, the Zoom Chatbot API needs no user login because it uses the client_credentials flow, in which the app trades its client ID and secret for a token. The guide's example:

```javascript
const credentials = Buffer.from(`${CLIENT_ID}:${CLIENT_SECRET}`).toString('base64');
const response = await fetch('https://zoom.us/oauth/token', {
  method: 'POST',
  headers: { 'Authorization': `Basic ${credentials}` },
  body: 'grant_type=client_credentials'
});

const { access_token } = await response.json();
```

That token covers bot actions only. User login and consent belong to the Zoom Team Chat API, which sends messages as a user and relies on the authorization_code flow.